Saving an access token between connections is what lets a Terraform apply succeed in GitHub Actions under Workload Identity Federation. The apply connects to plan and then connects again to apply, yet the Claude API, in its default setup, won't take the same GitHub Actions identity token twice. The federation environment variables leave the Anthropic Terraform provider failing here. The mechanism that keeps the access token for reuse is a federation profile.